To give Claude one more HTTP method on a host without losing the methods it already has, send the complete set that should apply afterward. Lists aren't appended to in the Claude Tag API, which is in beta for Claude Enterprise organizations only; the list in the request becomes the stored list. For an allow entry (a Bundle's domain rule) with the default `GET`, `HEAD`, and `OPTIONS`, the Python SDK request below ends with four methods and the same hosts, and `domain.match.methods` shows the result. The method doing the work is `bundles.domains.update`.

```python
client = anthropic.Anthropic()

domain = client.beta.organization.claude_tag.bundles.domains.update(
    "apr_01Tk7mWb4XcQ9dF2yLs8Vn3e",
    bundle_id="capp_011CZkZjLP1cWxj5EtMmdgbq",
    match={"methods": ["GET", "HEAD", "OPTIONS", "POST"]},
)

print(domain.match.methods)
```